Excel closed unexpectedly while Claude was midway through an action on a controller's workbook. The support engineer inspecting the add-in's storage afterwards finds a leftover entry in `claude-office-inflight` and wonders whether to clear it by hand.

Claude for M365 cleans this store itself. Each record belongs to a tool call and is deleted when that call ends, or when the user stops Claude, starts a new chat, or opens a saved conversation. It is also deleted while Claude waits for the user to answer a question or approve an action, then written again afterwards. When Office or the add-in closes or reloads during the call, as happened here, the record goes the next time a Claude for M365 add-in using the same store opens, provided more than 10 minutes have passed since the call began. Reopening the add-in after that point removes it.